Pass@k, as computed in the reranking evaluation of the Claude Cookbook's contextual retrieval guide (September 13, 2024), measures how often the correct "golden" chunks appear among the top k results. A golden chunk counts as found only when its stripped text is identical to a retrieved chunk's stripped `original_content`. Each query scores found chunks divided by golden chunks, and the Python code averages those scores across all queries and multiplies by 100.

```python
for golden_content in golden_contents:
    for doc in retrieved_docs[:k]:
        retrieved_content = doc["chunk"]["original_content"].strip()
        if retrieved_content == golden_content:
            chunks_found += 1
            break
query_score = chunks_found / len(golden_contents)
```